**An error that names the gateway, and a command that needs claude.ai**

A developer signed in to Claude Code through a Claude apps gateway may see an error message that names the gateway; that is how the CLI responds to Remote Control, which such sessions don't offer. A second gap comes from the CLI staying away from claude.ai while it runs through this self-hosted server. One command that depends on claude.ai, and is therefore not available, is `/design-sync`.